An IT lead at a logistics firm runs Claude Desktop on third-party inference (3P) through Amazon Bedrock Mantle, Amazon Bedrock's Anthropic-native API surface. Staff use Auto mode, and the lead wants to know what stops a dangerous action and what the provider learns along the way.

A safety check does the stopping. In Auto mode it reviews each of Claude's actions and blocks those that it judges risky. The session asks the organization's model provider for that review.

The request carries information with it. Every request that asks for the review describes the session to the provider, including details such as folder paths and a user name. The lead should expect those details to reach the provider whenever an Auto mode session asks for a review.